**Do I need a nested schema to tell Claude which categories and sub-fields I want from a lease-type agreement?**

A flat Python list of strings is enough to record them. In this legal summarization pattern for Claude, the list is called `details_to_extract`. Each string names one category and puts its sub-items in parentheses. Here are two entries for a sublease agreement:

```python
details_to_extract = [
    "Parties involved (sublessor, sublessee, and original lessor)",
    "Term and rent (start date, end date, monthly rent, and security deposit)",
]
```

The category gives the topic, and the parenthetical spells out exactly which items fall under it. Writing these down matters because a legal document can be summarized correctly in many ways, and Claude has difficulty choosing details without clear direction.